The `qodo-pr-resolver` skill in the Qodo plugin for Claude Code supports five platforms: GitHub, GitLab, Bitbucket, Azure DevOps, and Gerrit. The skill's job is to fetch Qodo's AI-generated review comments on the current branch's pull request, so that the user can fix the issues they raise from within the agent session.